**tres-tx-story: animation**

The tres-tx-story skill, from the TRES Finance plugin for Claude Code, animates its transaction diagram with two CSS keyframes. `flowDash` moves the dash pattern along each arrow by taking `stroke-dashoffset` to -40, and the gas arrow uses a different dash pattern and a slower cycle than the outflow and inflow arrows. `fadeUp` brings cards and sections into view with staggered delays.

```css
@keyframes flowDash { to { stroke-dashoffset: -40; } }
@keyframes fadeUp   { from { opacity:0; transform:translateY(14px); } to { opacity:1; transform:translateY(0); } }

Outflow arrows: stroke-dasharray:8 5; animation: flowDash 1.1s linear infinite;
Inflow arrows:  stroke-dasharray:8 5; animation: flowDash 1.1s linear infinite;
Gas arrow:      stroke-dasharray:4 4; animation: flowDash 1.7s linear infinite;
Cards/sections: opacity:0; animation: fadeUp .5s ease forwards; (staggered delays)
```